"Admin Console only" is a label for configuration keys of Claude Desktop on third-party (3P) deployments that only the Enterprise Admin Console can set. Claude Desktop ignores such a key in all three of the other places that usually accept configuration: an MDM (device management) profile, the local configuration file, and the response from a bootstrap server.